The head of a small advisory firm is about to forward an automatically drafted company preview to colleagues. He wonders whether the document itself tells readers that a machine wrote it and whose data it uses.

It does, if it was made from the earnings-preview-beta report template in the S&P Global plugin (anthropics/financial-services repository). The footer holds a disclaimer reading "Analysis is AI-generated — please confirm all outputs" and a line crediting S&P Capital IQ and Kensho, followed by the date:

```html
<div class="page-footer">
  <div class="footer-disclaimer">Analysis is AI-generated — please confirm all outputs</div>
  <div class="footer-meta">Data: S&P Capital IQ, Kensho | [Month Day, Year]</div>
</div>
```

The same disclaimer text also appears at the top of the cover page and the appendix. The plugin's README likewise warns that outputs are not guaranteed to be correct and should always be verified.